**Fetching a report two months later**

*Claude built a CSV report with the code execution tool back in the spring. I still have the file ID. Too late to grab it?*

It should still be there, provided nobody deleted it. When code execution creates a file in the Files API, that file persists until you delete it. Retrieve the contents with this endpoint, substituting your ID:

```text
GET /v1/files/{file_id}/content
```

The 30-day figure you may be thinking of belongs to container data: the uploaded files, execution artifacts and outputs inside the sandbox container where Claude ran the code are retained for up to 30 days. The copy in the Files API is outside that window and has to be removed by you.